Five minutes and twenty-five seconds keeps appearing in the traces of a vineyard's irrigation planner. Each time the soil-sensor service locks up, the agent's request ends in an error after that interval, and nobody on the team configured such a number.

The planner uses a Claude Managed Agents self-hosted worker (beta) built with the Python SDK, and the sensor service is a wrapped MCP server that the worker calls through an MCP client. That client has no timeout. In this setup, the Python backstop for a hung call is the worker's tool call limit, which fires after 325 seconds. Only then does the call become an error tool result.

To end the wait sooner, the team gives the MCP client a timeout shorter than 325 seconds. The figure is specific to the SDK: Go shares it, while the TypeScript backstop fires after about a minute.